A developer at a fitness-tracking company knows that his team's service account exists, yet the Claude API answers "not found" when Terraform looks for it. He suspects that someone removed it overnight.

The reply may be about his credential. When the Anthropic Terraform provider uses a federation profile or login that lacks `org:admin`, the API returns "not found" for service accounts, workspace service accounts and federation resources. A login that does hold `org:admin` gets the same answer if the person it belongs to is no longer an organization admin.

API keys behave differently: they receive a clear refusal instead of "not found".

He has two things to check before assuming anything is gone. First, whether the profile's rule has `org:admin`, or the login was made with `--scope org:admin`. Second, for a login, whether its owner is still an organization admin.